**Worked Example: A Two-Page Microsoft Memo with Claude**

An analyst needs a concise memo on Microsoft for an investment committee. Claude's single-company investment memo workflow fits: it runs on publicly available data through Claude's integrations, applies to any public company with sufficient data coverage, and yields a memo suitable for committee review or initial screening. The analyst has enabled the Daloopa and S&P Global integrations, each of which may require a separate subscription or API key.

Her first prompt states the provider, the metrics and the time span: "Using Daloopa, retrieve Microsoft's revenue, operating margins, and free cash flow for the last 12 quarters. Also pull segment revenue breakdowns for the same period." A second prompt gathers competitor and business relationship data from S&P Global.

She then asks Claude to set cloud segment growth against overall company growth, calculate the free cash flow conversion rate (how efficiently earnings become cash), and compare margins with the prior year and with competitors. The same prompt asks for notable changes in segment mix and for customer concentration risks in the relationships data.

Suppose the results show cloud growth accelerating and margins expanding. She follows up by asking whether competitors show similar trends, and she requests a peer margin comparison to learn whether the expansion is company-specific or industry-wide.

Her last prompt produces the document:

```
Create a 2-page investment memo for Microsoft including: executive summary with investment recommendation, business overview with segment analysis, financial performance highlighting the trends we identified, valuation using fair value compared to current price, and key risks. Format as a Word document.
```